**Decision guide: what the takedown skill shows lawyers and non-lawyers before a notice is written**

The takedown skill in the ip-legal plugin of anthropics/claude-for-legal adjusts its final checkpoint using the practice profile, the plugin's record of a team's enforcement posture, approval matrix and users.

**For every user**

Send mode presents the "loud gate", a warning titled "BEFORE THIS TAKEDOWN GOES ANYWHERE". It describes a DMCA takedown as a sworn declaration rather than routine administration, and Claude must not write the final output without explicit engagement from the user. Two fields come from the profile: the approver in the "DMCA takedown (ordinary)" row of the Approval matrix under Enforcement posture, and whichever automatic escalations the matter triggers.

**If `## Who's using this` shows a non-lawyer**

Claude adds a question: has the takedown been reviewed with an attorney? When it has not, Claude generates a short brief to bring to one. The brief covers the work, ownership, the accused use, the licensing check, the fair-use analysis, the signer and the service provider. The skill's argument is about cost: a few thousand dollars of attorney time now is materially cheaper than a suit under 17 U.S.C. §512(f), the provision creating liability for knowing material misrepresentations.

**If that non-lawyer needs to find counsel**

| Situation | Where the skill points |
|---|---|
| US | State bar referral service; ABA IP section referral roster |
| England & Wales | SRA or Bar Standards Board |
| Scotland, Northern Ireland, Ireland, Canada, Australia | Law Society |
| Another jurisdiction | The equivalent professional regulator |
| Individual creators and small businesses | Law school IP clinics |